"Want this every Monday morning?" is a question Claude is told to ask an owner a single time, and only after delivering a report the owner found useful; asking earlier would amount to "a subscription pitch." A yes stores the cadence alongside the report definition in `report-builder`, with a one-line confirmation: "Saved. This runs every Monday morning." A refusal or no reply ends the matter for good. These rules belong to `report-pack`, in Anthropic's Small Business plugin.